**Which Claude Agent SDK reference session store should you start from?**

A `SessionStore` adapter mirrors Claude Agent SDK transcripts to a backend you run: the SDK calls its `append` method to write entries and its `load` method to read them back for resume. Both SDK repositories contain runnable reference adapters, one per storage type, each showing how those two methods map onto that kind of backend. Look under `examples/session-stores/` in `anthropics/claude-agent-sdk-typescript` or `examples/session_stores/` in `anthropics/claude-agent-sdk-python`.

**If your backend is an object store,** start from the S3 example (`examples/session-stores/s3` in TypeScript, `s3_session_store.py` in Python). Every `append()` call produces one part file. To rebuild a transcript, `load()` lists the parts, sorts them and concatenates them.

**If your backend is a key-value store,** start from the Redis example (`examples/session-stores/redis`, or `redis_session_store.py`). Each transcript is one list that `append()` pushes to and `load()` reads in range, and a sorted index tracks the sessions.

**If your backend is a relational database or a document store,** start from the Postgres example (`examples/session-stores/postgres`, or `postgres_session_store.py`). Each entry becomes one row or document holding JSON, and a key assigned on insert sets the order.

The choice follows the storage type, so a backend other than S3, Redis or Postgres still has a starting point in whichever example is closest. None of the three is published as a package. You copy the adapter into your project, install the client for your backend and adapt the code. All three accept a client instance that you have already configured, which leaves credentials, TLS, region and pooling under your control.